Currencies, currency pairs, the order book, tickers, candles and public trades each have a matching tool in a Claude plugin from Revolut LTD. The tool names are `get_currencies` and `get_currency_pairs` for the first two, followed by `get_order_book`, `get_tickers`, `get_candles` and `get_public_trades`. These market data tools are part of the Revolut X plugin.